The Cucumber Studio MCP server, a Model Context Protocol server listed in the Claude plugin marketplace, enables AI assistants to retrieve four kinds of material from Cucumber Studio's testing platform. These are test scenarios, action words, test runs and project information. The server obtains this data through its integration with the Cucumber Studio API.